About 10 minutes is the estimated duration beyond which the Claude API Python SDK declines a request that is not streamed. The reason is that connections left idle get dropped. A developer meets this limit after setting a large `max_tokens`, and it surfaces as a `ValueError`. Streaming avoids the refusal, through either `messages.stream()` or `stream=True`, and so does an explicit override of `timeout`.

```python
with client.messages.stream(
    model="claude-opus-5-6",
    max_tokens=64000,
    messages=[{"role": "user", "content": "Write a detailed user manual"}]
) as stream:
    final_message = stream.get_final_message()
```